A student building a meeting archiver for a capstone project has connected to a Zoom call. Data is flowing, but he doesn't know where his code picks it up or what the bytes contain.

Zoom RTMS media is consumed with handlers of the form `RTMSManager.on(event, callback)`, as shown in the media-types reference of the Zoom plugin for Claude. The `audio`, `video` and `sharescreen` callbacks receive `{ buffer, userName, timestamp }`. The `transcript` callback receives `{ text, userName, timestamp }`.

```javascript
RTMSManager.on('video', ({ buffer, userName, timestamp }) => {
  videoDecoder.decode(buffer);
});

RTMSManager.on('transcript', ({ text, userName, timestamp }) => {
  saveTranscript(userName, text);
});
```

The contents of `buffer` depend on the event. For `audio` it holds PCM 16-bit samples. For `video` it holds H.264 NAL units, which he can decode with FFmpeg, save or stream. For `sharescreen` it holds a JPG or PNG image or an H.264 frame.